Before her investment club's next meeting, a schoolteacher has promised to present on one company's finances. She wants its financial statements, what analysts report and any relevant events, and she asks whether one Claude plugin could cover all of that.

Clear Street, a plugin in the Claude marketplace for researching stocks and options, lists seven tools for an instrument's financials and events, where an instrument is a security such as a stock. For the numbers there are `get_instrument_fundamentals`, `get_instrument_balance_sheets`, `get_instrument_income_statements` and `get_instrument_cash_flow_statements`. Analyst coverage comes under `get_instrument_analyst_reporting`. Events are handled by `get_instrument_events` and `get_all_instrument_events`. Balance sheet, income statement and cash flow each have their own tool, so the three statements she plans to show are all represented in the plugin's list.